Where does a customer's plan go, and where does their country go, when you create a Claude Platform user profile (the record that attributes requests to one end customer)? A value like `{"plan": "pro"}` goes in `metadata`, at the top level of the `POST /v1/user_profiles` body. Country belongs with `entity_type`, `reference_id`, `onboarded_at`, `account_status` and `email_hash` inside the optional `external_user_details` object.

```json
{
  "external_user_details": {
    "country": "ES",
    "account_status": "active"
  },
  "metadata": {
    "plan": "pro"
  }
}
```

Whether the body is empty or filled in, the response is the profile and its `uprof_` ID.